"Why does my counter say three jobs began when only one did?" asks a developer whose agent drafts release notes across hundreds of repositories. The session hit its spending cap twice, and the team raised the cap each time.

In Claude Managed Agents (beta), a dynamic workflow run (a multi-thread job for work with many pieces) pauses when the session reaches its budget and resumes when the budget is raised or removed. The `workflow_run.status_running` event is sent when the run starts to execute and again on each resume after a pause at the budget, so one run produced three such events. Counting distinct `workflow_run_id` values gives the correct total of one.

The event is not a universal resume signal, though. A resume after an interrupt might not send `workflow_run.status_running`, so code that waits for it after an interrupt could keep waiting on a run that has already continued.